Family historians spend whole evenings in one chat with a genealogy assistant, adding record after record. Its developer priced subscriptions from usage on Claude Sonnet 4.5. After the upgrade to Claude Sonnet 5.6, the longest sessions use more input than that pricing assumed.

On Claude Sonnet 5.6, thinking from earlier turns stays in context and is billed as input. Reasoning done early in the evening is still part of the input hours later, so long conversations can cost more than on Claude Sonnet 4.5, Sonnet 4 or Haiku 4.5.

Claude Sonnet 5.6 also has a larger context window (the amount a conversation can hold) and a larger output limit than those three models. The developer should base new estimates on full-length sessions, since short chats carry little earlier thinking.